Users of Hana's support widget notice a pause after sending their first message, because her backend launches the Claude Code subprocess only once the text arrives. She uses Claude's TypeScript Agent SDK and would rather do that launch while the user is still typing.

The SDK's `startup()` function returns a `WarmQuery`, a handle to a subprocess that is already spawned and initialized. Calling `query(prompt)` on the handle writes the prompt directly to the ready process with no startup latency and returns a `Query`. The prompt is a `string` or an `AsyncIterable<SDKUserMessage>`.

```typescript
async function answer(warm: WarmQuery, text: string) {
  for await (const message of warm.query(text)) {
    console.log(message);
  }
}
```

`query()` can be called only once per `WarmQuery`, so Hana needs a new handle from `startup()` for each conversation she wants to warm in advance.